**What does provider_config look like for an AWS external key?**

*Can someone show me how the AWS part appears when the Claude API returns an updated external key?*

The Update External Key endpoint (`POST /v1/organizations/external_keys/{external_key_id}`) returns an `ExternalKey` object, and its `provider_config` holds the KMS provider identity and auth coordinates. In an example response for an AWS key, it looks like this:

```json
"provider_config": {
  "kms_arn": "arn:aws:kms:us-east-1:111122223333:key/abcd1234-5678-90ab-cdef-000011112222",
  "type": "aws",
  "region": "us-east-1",
  "role_arn": "arn:aws:iam::111122223333:role/anthropic-cmek"
}
```

The `type` value `"aws"` marks the provider, `kms_arn` is the ARN of the KMS key, `region` is a region such as `us-east-1`, and `role_arn` is a role ARN. Keep in mind that `provider_config` cannot be changed once any workspace references the config.